**Postmortem exercise: the Go agent that rarely hit its prompt cache**

*Scenario.* A service written in Go runs a Claude agent that edits code in a loop. Agentic tool use is a strong fit for prompt caching, the feature that lets the API resume from a stored prompt prefix, because multiple tool calls and iterative code changes typically need a new API call at each step. In this scenario `cache_read_input_tokens` stayed low while `cache_creation_input_tokens` stayed high.

*Locating the fault.* The team used cache diagnostics, a feature in which the API compares consecutive requests and reports the point where the prompt prefix diverged. It automates much of the comparison that would otherwise be done by hand.

*First cause: key order.* The service rebuilt earlier `tool_use` content blocks on each step, and the keys came out in different orders:

```text
step 4: {"path": "main.go", "line": 12}
step 5: {"line": 12, "path": "main.go"}
```

Some languages, Go and Swift among them, randomize key order when converting to JSON, and that breaks caches. The fix was to serialize the keys of `tool_use` blocks in a stable order.

*Second cause: shifting settings.* The agent changed `tool_choice` between planning and editing steps, and it sometimes attached a screenshot. A change to `tool_choice` invalidates the cache, as does a change in whether images are present anywhere in the prompt, and a new entry then has to be created.

*Follow-up actions.*

1. Hold `tool_choice` and image usage steady across the loop.
2. Keep the thinking configuration and `output_config.effort` consistent between calls as well.
3. Apply the same review to the team's chat agent, since extended conversations with long instructions or uploaded documents also gain lower cost and latency from caching.